**Half the settings menu seems to be missing**

Chloe in HR was recently given the job of managing members in her company's Claude Enterprise organization. Comparing screens with the Owner, she notices that her Organization settings page lists far fewer sections, and she reports it as a bug.

This is how delegated admin permissions look. For a member in a custom role, a permission set received through group membership, Organization settings shows only the sections that the member's permissions cover. Sections outside those permissions are hidden entirely. Where a member has view access, the page appears as read-only with controls disabled. If Chloe needs a section she can't see, an administrator can add that permission to her role or put her in a group whose role covers it. Analytics access appears in a different place, under Settings > Analytics.